**Our own tool function runs through the Anthropic SDK's tool runner. Why does OpenTelemetry show no span for it?**

*An admin enabled tracing for the Claude API last week, and I assumed that captured everything.*

API tracing alone does not capture client-side work. Client tools executed by the tool runner are traced by SDK tracing, the OpenTelemetry tracing that comes from the Anthropic SDK. Two other kinds of activity follow the same rule: tools running in a self-hosted sandbox, and other requests from the SDK, such as uploading files. All three appear with SDK tracing and are absent with API tracing alone. Set up SDK tracing in your application. You can leave API tracing on, since the two together cover all three.